**`ENABLE_TOOL_SEARCH=auto` and `auto:N`**

`ENABLE_TOOL_SEARCH=auto` puts Claude Code's MCP tool search into threshold mode. MCP tools that would otherwise be deferred load upfront as long as their definitions total under 10% of the context window. Once the total reaches 10% or more, tool search turns on, and those tools can stay deferred even if the total later drops below 10%. The form `auto:N` swaps in your own percentage, with `N` from 0 to 100.

```bash
# Use a custom 5% threshold
ENABLE_TOOL_SEARCH=auto:5 claude
```